# What feeds an agent loop, and what shape it takes

An agent loop is a repeating cycle. Claude receives a prompt, decides whether to respond or call tools, reads the tool results, and goes around again until it produces a response with no tool calls. Claude Code runs this loop, and the Claude Agent SDK lets Python and TypeScript applications run the same one. Three design questions follow.

The first is what the agent knows about the codebase it works in. The Agent SDK can load a project's CLAUDE.md, its skills, and its filesystem hooks. An agent given these follows the project's conventions automatically. In TypeScript the option is written this way, and it loads from the current directory:

```typescript
options: {
  settingSources: ["project"]
}
```

The Python equivalent is `setting_sources=["project"]`.

The second question is where the work happens. A request such as "refactor the auth module and update the tests" can chain dozens of tool calls over many turns. When a task is long or expensive, the parts that can be isolated belong with subagents, because offloading them keeps the main context lean. The `SubagentStart` and `SubagentStop` hooks, callbacks that fire when a subagent spawns or completes, can track and aggregate parallel results.

The third question is the design of the loop itself. Loops designed in Claude Code span a range from turn-based loops to goal-based and proactive ones. The blog post "Loop engineering: getting started with loops" is a practical guide to that range.